**Describing your own function to a model in the Claude API**

To offer a function such as a stock price lookup to the model, a developer gives it a name, preferably explains what it does, and specifies the shape of its input. The explanation goes in `description`, which may be skipped though including it is strongly recommended. The shape goes in `input_schema`, a JSON schema for the `input` in the model's `tool_use` blocks.

```json
{
  "name": "get_stock_price",
  "description": "Get the current stock price for a given ticker symbol.",
  "input_schema": {
    "type": "object",
    "properties": {"ticker": {"type": "string"}},
    "required": ["ticker"]
  }
}
```

Unlike server tools (web search is one), which each behave in their own way, this is a client tool definition, and it goes in the Claude API's `tools` array.